**Is Qodo basically another AI code generator built on Claude?**

Code generation is only part of it. Qodo, an Anthropic customer, also uses Claude to automatically review, test and validate that code meets production requirements, and it applies those checks whether a human or an AI wrote the code. Anthropic's customer story on Qodo describes the problem behind this: AI coding tools let developers write code much faster, but most AI-generated code isn't properly reviewed, tested or checked against company standards before deployment. Qodo's aim is to close that gap.